**I want to add an MCP server that runs on my own machine, but I can't find a Developer page in Settings. Claude Desktop on 3P. Help?**

Claude Desktop on third-party (3P) has two possible locations for local MCP (Model Context Protocol) servers. The first is **Settings > Developer**. When that page is missing, as it is for you, open **Settings > Desktop app**, find **Extensions**, click **Manage** next to it, and scroll to **Local MCP servers**. Both routes depend on your administrator leaving this ability on: if the managed configuration sets `isLocalDevMcpEnabled` to `false`, users can't add local MCP servers in Settings. A server you add this way applies only to that device.